Someone with a working prototype and no paying customers wanted to hear how other small companies had crossed that gap. The Founder stage at Code with Claude London: Extended, on 20 May 2026, was aimed at that question. It featured founders and technical leaders from startups built on Claude, walking through the bets they made, the road from prototype to first revenue, and their judgement calls.

Anthropic framed the stage with a view of its own: "When anyone can build, the founder's edge is knowing what to build and sticking with it." Scheduled talks included "I built an entire music tech company with Claude" by Asep Bagja Priandana of Nanas Sound and "Running every layer of two businesses with Claude Code" by Kevin Collins of echofold.ai / fractium.ai.